Accepting or rejecting an organization's connector request takes one POST to /v1/organizations/connector_requests/{directory_connector_id} with a suffix: `/approve` to accept it, `/deny` to reject it. Whichever decision is sent, the result is a pointer to `anthropic.BetaConnectorRequest`. In the Anthropic Go SDK these two beta actions are separate methods, `ConnectorRequests.Approve` and `ConnectorRequests.Deny`, addressed by the directory connector ID:

```go
client.Beta.Organization.ConnectorRequests.Approve(ctx context.Context, directoryConnectorID string, body anthropic.BetaOrganizationConnectorRequestApproveParams) (*anthropic.BetaConnectorRequest, error)
client.Beta.Organization.ConnectorRequests.Deny(ctx context.Context, directoryConnectorID string, params anthropic.BetaOrganizationConnectorRequestDenyParams) (*anthropic.BetaConnectorRequest, error)
```